Suppose a crop insurance quoting service wants its authorization server to accept only the grants meant for agent tool access. The agents run on a self-hosted Claude Managed Agents deployment, and the server is Keycloak. Keycloak can accept the deployment's workload authorization grants, but it doesn't check `typ`, so the realm needs a substitute.

The substitute is the claim `platform`, which only grants carry. The administrator requires it with two objects:

- A client profile whose `jwt-claim-enforcer` executor limits `platform` to `managed_agents`.
- A client policy that applies the profile, with an `identity-provider-alias` condition that lists the deployment's identity provider.

To prove that the rule works, the administrator replaces the executor's claim name with one that grants lack, such as `platform_test`, and has an agent call a tool in a new session. The session's deployment log must show an `answer` of `invalid_request`. The change is then undone.